`anthropic-messages`, `bedrock-invoke` and `vertex-raw-predict` are the values of `inference.gateway.format` on a self-hosted Claude Managed Agents server, and each one goes with `inference.provider: gateway`. They describe what your model gateway, a service that you run to receive the server's model calls, accepts: Claude API requests, Amazon Bedrock's InvokeModel format, or the `rawPredict` format of Claude Models on Google Cloud (Google managed). One kind of gateway needs none of them. If it takes the same requests as the Claude API and one long-lived credential, the default `anthropic` provider is enough, with `ANTHROPIC_BASE_URL` set to the gateway's address.